**What the stream shows when the money runs out**

An engineer is building a live dashboard for a data-cleaning service and wants a banner reading "paused: spending limit reached". He needs to know which messages arrive at that moment and in what sequence.

A Claude Managed Agents session created with a budget pauses when its consumed list cost reaches the cap. On the event stream (`GET /v1/sessions/{id}/events/stream`), the pause arrives in this order:

1. `session.thread_status_idle` with `stop_reason: budget_reached`, for each thread as it pauses.
2. `session.usage`, a snapshot of cumulative usage and tracked list cost.
3. `session.status_idle` with `stop_reason: budget_reached`.

The dashboard can mark individual threads as paused at step one and record the cost at step two. The banner belongs at step three, since the session-level `stop_reason` is the one to use for detecting the pause.